**Users open our Claude assistant maybe twice a day. How do I make the prompt cache last that long?**

You can't with a TTL setting alone. Claude prompt caching offers two lifetimes, 5 minutes and 1 hour. Once more than an hour separates the starts of requests that share a cached prefix, neither one helps directly, because the entry is gone before the next request arrives.

Two approaches remain. One is pre-warming: re-warm the cache on a schedule, so that the entry exists when real traffic shows up. The other is to accept the cold miss, where the first request after the gap finds nothing to read. Measure the gap across all requests that share the prefix in the same cache, since any read refreshes the timer.